Clicking **Skip for now** twice lets the Claude Console create a Linked billing (beta) OAuth app without any authentication settings: once when the dialog box asks for client authentication, and again on the **API authentication** screen. Both sets of settings are postponed rather than dropped, and the developer enters them afterward. While they remain empty, a warning on the app's page says what to set up next.